Both the setup component and the tunnel client of a Claude Enterprise MCP tunnel have to be told where your forward proxy is, so a Helm install states the address twice. Whatever you write ends up in the Helm history and the pod spec. For that reason, put no credentials in it, and favor a forward proxy rule that lets the stack through without any. The entry `{name: HTTPS_PROXY, value: "http://proxy.example.corp:3128"}` goes in the `setup.extraEnv` list and again in `tunnel.client.extraEnv`, under the `tunnel` key that `values.yaml` already has.